`omitClaudeMd` is a Claude Code subagent setting that launches one of your own subagents without the user, project, and local CLAUDE.md files. Put it in the subagent's frontmatter, or set it to true in the `--agents` JSON:

```yaml
omitClaudeMd: true
```

A subagent defined this way loads only the managed policy files at startup. When the definition itself comes from managed settings, the subagent loads none of the CLAUDE.md files at all.